**Interview practice: streaming a summary of Claude's thinking**

An interviewer checking Claude API knowledge might ask these four questions. A strong reply follows each one.

**How does a request ask for a thinking summary?**
"I set `display` to `"summarized"`. That key belongs inside the `thinking` parameter, alongside `type`. With adaptive thinking on `claude-opus-5-6`, the Python argument reads `thinking={"type": "adaptive", "display": "summarized"}`."

**Once the response streams, how do you stop the summary from leaking into the answer?**
"A delta is one incremental piece of content, and I look at `delta.type` before reading it. For `thinking_delta` I read `delta.thinking`, which is summary text. For `text_delta` I read `delta.text`, which is the answer."

```python
match delta.type:
    case "thinking_delta":
        print(delta.thinking, end="", flush=True)
    case "text_delta":
        print(delta.text, end="", flush=True)
```

**Our service still runs a version 4 model. Is the feature limited to version 5?**
"No, six version 4 models are supported. Four are Opus: `claude-opus-4-5-20251101`, `claude-opus-4-6`, `claude-opus-4-7` and `claude-opus-4-8`. The other two are `claude-sonnet-4-6` and `claude-haiku-4-5-20251001`. I would also check what the chosen model does with each `thinking` value, since the argument I quoted was for Claude Opus 5.6."

**What is the feature's zero data retention status?**
"Streaming thinking summaries is ZDR eligible, where ZDR stands for zero data retention. The complete answer includes the exception, which is that Covered Models are subject to restrictions."

A weak reply to the first question places `display` at the top level of the request, and a weak reply to the last one omits the Covered Models exception.